A nursing student's anatomy tool, built by Claude, worked well yesterday. After her latest change, the "Respiratory" tab no longer filters anything and one structure refuses to highlight. She has no programming background and is bracing herself to read through the code.

She doesn't need to. When something breaks in an interactive tool Claude built, she can paste the error message straight into the chat. If there is no error text, describing what she sees works too, for example: "Clicking the Respiratory tab leaves every structure visible, and the heart doesn't highlight on hover."

From that, Claude can trace the app's logic and identify the issue, which spares her from debugging the code herself. Either input is useful: the exact error, or a plain account of the symptom.